Customer feedback piles up between planning cycles whether or not anyone reads it. Claude Cowork can produce a fresh Voice of Customer brief on a regular cadence, for instance running `/synthesize-research` every Friday at 4pm against `Product/voc-<current-quarter>` plus live Slack and Zendesk sources and saving the result there as `voc-brief-<date>.md`. The feature behind this is the scheduled task, set up either through Scheduled in the sidebar or by simply asking Claude.